**Q: I've worked in program evaluation for years. What does Prosper Global's MEL team concretely do with Claude?**

Prosper Global's monitoring, evaluation, and learning (MEL) team has faced a core challenge: establishing consistent analytical frameworks across a portfolio of more than 200 programs, not just within one. Nayid Orozco, who manages the organization's Claude deployment, told Anthropic that the team's work with Claude includes building and refining logic models, which are key to program and strategy design, and indicator frameworks, which set the metrics for measuring outcomes. It also includes processing datasets and running statistical analysis in real time. The team also turns messy source material into program evidence summaries, often across English, Spanish, and French, ready for donor reporting and data-driven decision making.